Public re-annotation efforts such as MMLU-Redux and SWE-bench Verified follow an approach that can be automated: one isolated model call per task, a tight audit prompt, and structured verdicts that are aggregated and clustered by flag type, with example task IDs for the top issues. The cost is roughly N cheap-model calls for N tasks, usually small next to the eval's own inference cost, but Claude must get the user's approval with an estimate before spending their budget. For sets larger than a few hundred items, this is Tier 3 of the eval-audit-and-sweep skill in `anthropics/cwc-workshops`.